Context and information for design work come to Claude through six tools in one Claude marketplace plugin. Two are named for info, `get_basic_info` and `get_wonder_info`. Two are named for context, `get_design_context` and `get_additional_context`. The remaining pair is `get_design_guidelines` and `get_skills`. These belong to Wonder, the plugin for creating and editing designs with Claude on a canvas that it can read and write to.